# Lab notebook: a day of testing Linked billing with a test user

These notes come from trying out Linked billing, the Claude Platform OAuth beta that bills an app's Claude API requests to a customer's Claude organization. Priya, who is on the app's **Test users** list, played the customer.

**Morning.** Priya clicked **Link and authorize**, but our callback handler crashed and never exchanged the code. Her organization's Admin and Billing members heard nothing. That is expected: approval by itself sends no linking email.

**Second attempt.** With the handler fixed, the back end exchanged the code, which is the step that triggers the email. It linked to her organization's Linked platforms page. Some organizations get no emails at all, so the test doesn't assert on it.

**Third approval.** Priya approved once more while still linked. No email goes out in that case.

**Afternoon.** A background job picked up a refresh token that another process had used two minutes earlier. Reuse more than 30 seconds after first use ends the connection, and the customer isn't emailed about it. Within seconds, billed requests returned `user_profile_billing_not_authorized`. We relinked with the same profile and filed a bug against the job.

**Cleanup warnings for the team.**

- Taking Priya off **Test users** ends the connection that she approved, without an email to her organization.
- Deleting the app ends every customer connection at once, also without email.

Anyone doing either should tell the affected customers directly.